**What sets a code map apart in the Playground plugin, and what happens when I click a component?**

The code map template of the playground skill in Anthropic's claude-plugins-official repository names click-to-comment as the key differentiator for code maps. Clicking a node opens a modal showing the component name, its file path and a textarea for your note. Saving adds the comment to the comments list and marks the node with a visual indicator, a colored border. The sidebar lists every comment with the component name, a preview of the text and a delete button. Deleting a comment removes it from the list, updates how the node looks and regenerates the prompt that you copy into Claude.